A junior developer, Ifeoma, sees three comments from Claude on her first pull request, one of them tagged as severe. She waits an hour, expecting either a red "blocked" verdict from the bot or a commit that repairs the problem. Neither arrives, and she wonders whether something is broken.

Nothing is. The comments come from Code Review, the Anthropic-hosted service on Team and Enterprise plans that reviews pull requests through the Claude GitHub app, and it posts findings only. Code Review never approves or blocks a pull request, and it doesn't push fixes. Claude flags things, and the judgment call stays with a human.

The next move therefore belongs to Ifeoma. She reads each finding, decides with her reviewer which ones to act on, fixes the code and pushes the change herself.